Every `AnthropicBedrock()` or `AsyncAnthropicBedrock()` construction that omits `aws_region=` depends on its deployment for a region once the `anthropic` Python SDK is on 1.x. During the upgrade, each one is compared with the places that can supply it: env files, Dockerfiles, deployment manifests and AWS profile config. A call whose deployment demonstrably provides a region needs no edit. A call with none needs `aws_region=` or `AWS_REGION`, since a missing region now raises `ValueError`.

```python
client = AnthropicBedrock()  # fine on 1.x only if the deployment sets a region
```